**A rollback whose outcome is unknown**

An administrator rolls a plugin back with `POST /v1/organizations/plugins/{plugin_id}`, and the call ends in a `500`. Sending it a second time is fine, because changing the version that members are served is safe to repeat in the Claude Enterprise Plugins API. Identical treatment applies after a `503` or a lost response. Reading data, validating a marketplace, setting an installation setting, and setting a marketplace default are also repeatable. That safety does not extend to every call: an upload that failed this way might already have been stored.